`agent-sdk-verifier-ts` and `agent-sdk-verifier-py` are the verifier agents that the `/new-sdk-app` command uses for TypeScript and Python projects respectively. According to that command, part of the Agent SDK Development Plugin in anthropics/claude-plugins-official, the agent checks four things in a Claude Agent SDK application: SDK usage, configuration, functionality and adherence to official documentation. The check produces a verification report, and the command tells Claude to review that report and address any issues it raises.